Priya, an in-house employment lawyer, already uses several of Anthropic's legal plugins. A colleague mentions that other practitioners publish their own add-on skills on GitHub, and she wants one place to find them and keep them current.

That place is the Legal Builder Hub plugin (`legal-builder-hub`) in Anthropic's `claude-for-legal` GitHub repository. It handles discovery and installation of community legal skills. It browses GitHub registries, which are repositories that list skills, such as `lpm-skills`. It installs the skills she picks and updates them afterward. It also surfaces related community skills inside her other legal plugins while she works.

The plugin's README says it is for everyone using the other legal plugins and sums up its role in one line: "This is the app store." Priya's first step is the setup command:

```
/legal-builder-hub:cold-start-interview
```